**Briefing: the Planday integration for Claude**

The Claude marketplace at claude.com lists Planday with the tagline "Manage Planday scheduling" and marks it as early access. The integration links Claude directly to a person's Planday account, so that scheduling, shifts and team absences can be managed through natural conversation.

**Purpose.** The listing says the integration is meant to save time and streamline daily operations by bringing workforce insights into the user's workflow. A user asks Claude for the information instead of switching tabs. Three sample requests illustrate the idea: finding out who is on shift next Saturday, seeing how much annual leave an employee named Anna has left, and verifying the working-time compliance of an employee named James before his next shift is booked.

**Capabilities.** The work falls into four core areas:

- Scheduling covers viewing, creating, assigning and publishing shifts by department, employee or date.
- Employees covers looking up staff groups, roles and department structures.
- Absence covers checking live leave balances and reviewing policies.
- Compliance covers checking working-time rules on a schedule.

Each sample request lines up with one of these areas. The Saturday question is a scheduling view by date, the question about Anna is a leave balance check, and the question about James concerns working-time rules.

**Setup.** According to the listing, the connection is made securely through the user's standard Planday login, and zero configuration is required.